A finance lecturer has pre-analyzed NVDA and AMD and is deciding which companies to use in front of her students. The presenter notes for Anthropic's Research Desk workshop, a Claude Managed Agents sample, give suggestions for two acts.

In Act 3 she should analyze a ticker that she didn't seed, such as MU or AVGO. While it runs, she walks through the seeded session in the Claude Console, with its sub-agent threads and grader events, and shows the seeded scorecard row and memory note. The new row appearing is the payoff.

For Act 5 the notes call three tickers "the sweet spot", at about 10 minutes of fan-out to analyst sessions. Because desk memory already holds the seeded notes, the head of research agent reads memory first and dispatches analysts only for what it doesn't know.